**Archive or delete: which gets a session's disk back faster in self-hosted Claude Managed Agents on Kubernetes?**

Archiving is usually faster. Archive the session after its turn ends, and the dispatcher (the component that gives each session its sandbox pod) usually deletes the volume within about 5 minutes. Deleting the session frees it too, usually within 20 minutes. A session ended by an error usually loses its volume within about 5 minutes.

The volume holds `/workspace` and is 10 GiB by the chart's defaults. It remains after the pod goes away so that the session's next message finds its files. No volumes are freed while the dispatcher can't reach your server or its environment key is refused, and a `Retain` reclaim policy keeps the disk after any deletion.